**What was the timeline for `claude-3-haiku-20240307`, and what replaces it?**

That ID is Claude Haiku 3. Anthropic announced its deprecation on February 19, 2026 and scheduled retirement for April 20, 2026, about two months later. The retirement took place on that date, and all requests to the model now return an error.

The recommended migration target is Claude Haiku 4.5. Take care not to confuse Claude Haiku 3 with Claude Haiku 3.5 (`claude-3-5-haiku-20241022`). On February 19, 2026, Claude Haiku 3.5 was retired on the Claude API, while Claude Haiku 3 only received its deprecation notice.